**Archiving versus deleting Managed Agents sessions on Claude Platform on AWS**

*Can I let a cleanup job archive sessions but never delete them?*

Yes. Claude Platform on AWS gives archiving and deleting separate IAM actions, so grant `aws-external-anthropic:ArchiveSession` and withhold `aws-external-anthropic:DeleteSession`. The main Claude Managed Agents session routes map like this:

| Route | IAM action |
| --- | --- |
| `POST /v1/sessions` | `CreateSession` |
| `GET /v1/sessions` | `ListSessions` |
| `GET /v1/sessions/{id}` | `GetSession` |
| `POST /v1/sessions/{id}` | `UpdateSession` |
| `POST /v1/sessions/{id}/archive` | `ArchiveSession` |
| `DELETE /v1/sessions/{id}` | `DeleteSession` |

If the job finds sessions by listing them first, add `ListSessions`. In CloudTrail, every one of these actions is a Data event, the class for high-volume, data-plane operations.